Your Anthropic account representative is one of two sources for the latest information on zero data retention (ZDR) eligibility across Claude products and features. The other is your contract terms. The feature eligibility table lists which Claude API features each data handling arrangement covers, but for the most up-to-date answer on whether a product or feature is ZDR-eligible, Anthropic directs customers to the contract or the representative.